**Q: For the overnight report in Claude for Manufacturing, who is responsible for what?**

A: Responsibility is split in two, and the plugin's scheduling document says both halves have to hold.

The plugin provides a run that is safe to execute unattended. That means three things: the run asks nobody anything, it is idempotent (a re-run for the same production day rewrites that day's report), and it reports its own gaps rather than stalling on them.

The host provides the trigger, meaning whatever wakes a Claude session on a cadence. Claude for Manufacturing consists of skills and has no running process, so it cannot supply that half itself.